After merging three branches that all touched the agent files of a parking-permit chatbot, Lucía sees only the word "update" in the plan and is unsure which fields would actually change.

`ant apply` (CLI 1.30.0 or later), which syncs Claude API resources with files, offers two ways to look closer before anything is modified. In an interactive terminal it pauses at this prompt:

```text
Apply these changes? (y)es / (n)o / (d)etails
```

Answering `d` shows the details first. The other way is the `--dry-run` flag, which prints the same detailed plan and exits without changing anything:

```bash
ant apply . --dry-run
```

Either way, Lucía gets the fields of each resource that would be created and a field-by-field diff of each update, so she can check the merged result against what the three branches intended.